Where a rule applies, what triggers it and what happens next each have their own key in the rules that the Claude Cookbook content moderation pipeline adds from one sentence: `scope`, `when` and `action` (`"flag"` or `"block"`). The first two hold conditions shaped like `{"field": ..., "op": "eq", "value": ...}`, negated by nesting inside `"not"`. Four more keys complete the JSON rule object: `id`, `policy_text`, `uses_llm_fields` and `policy_ref`, which reads `"custom"`. This made-up rule only illustrates the format.

```json
{
  "id": "custom_signup_bonus_over_1000_nj_block",
  "policy_ref": "custom",
  "policy_text": "Sign-up bonus offers greater than $1000 are blocked outright in New Jersey.",
  "action": "block",
  "uses_llm_fields": true,
  "scope": {"field": "state", "op": "eq", "value": "NJ"},
  "when": {"field": "signup_bonus_over_1000", "op": "eq", "value": true}
}
```